**Separate buckets per workspace under EFS?**

*We'd like staging and production workspaces to write to different buckets. I thought the bucket was an organization-wide choice. Is it?*

It can be set per workspace. With Enterprise Frontier Safeguards (EFS), which is in beta and requires a bucket in your own cloud account, each workspace can use its own bucket on Claude Platform and on Claude Platform on AWS. You select each workspace's bucket in the Claude Console, so staging and production can point to different ones.

Take one extra step if the buckets would be in Google Cloud Storage: talk to your Anthropic account team first. Anthropic limits the number of buckets and workspaces there, so have that conversation before building out the layout.